**Merge rules for a stdin body plus flags in `ant`**

The merge in Anthropic's `ant` CLI combines a stdin body with the command's flags into one Claude API request. The outcome depends on the field type:

| Field given in both places | Result |
|---|---|
| Top-level scalar | The flag wins |
| Top-level array | The flag replaces the stdin array entirely, with no appending |
| Object | The winner can depend on the `ant` version |

Because of the last row, set an object such as `model` on `ant beta:agents create` (a beta command) in the body or in flags, never in both.